Before changing the `model` value in a Claude Messages API request, say from `claude-opus-4-7` to `claude-opus-4-8`, a team that depends on prioritized capacity should look at which model its agreement was made for. Prioritized capacity comes from a Priority Tier commitment, and each such commitment is tied to one specific model version. This applies only to organizations with an existing commitment, since service tiers are a legacy feature and Anthropic does not offer new Priority Tier commitments for purchase.